**My agent has a custom `get_weather` tool plus web search. Which stop reason tells me it's my turn to run code?**

Look for `tool_use`. In the Claude Messages API, whenever Claude stops to call a client tool (a tool that your own code runs, like `get_weather`), `stop_reason` is `tool_use` and never `pause_turn`. The value `pause_turn` belongs to server tools such as web search: it appears when the server-side sampling loop reaches its iteration limit, which defaults to 10 iterations for each request. The two need separate branches. On `tool_use`, run the client tool and return its result. On `pause_turn`, send the assistant content back so that Claude can continue, or use the resumption token if the request enables the Resumable Messages beta.